Twenty names appear in Camille's Claude spending export, although her Claude Enterprise organization has several thousand members. As the license administrator, she is mostly interested in the lightest spenders.

Twenty is the default page size of the legacy `GET /v1/organizations/analytics/user_cost_report` endpoint (scope `read:analytics`). The `limit` parameter accepts 1 to 1000 rows. To continue past a page, she sends the previous response's `next_page` value as `page`, an opaque cursor that is passed back unchanged.

Ranking has two controls. `order_by` picks the metric, either `amount` (the default) or `list_amount`. `order` picks the direction, either `desc` (the default) or `asc`. For the lowest spenders first, in large pages:

```
GET /v1/organizations/analytics/user_cost_report?starting_at=2026-03-01T00:00:00Z&limit=1000&order=asc&order_by=amount
```

Camille repeats the request with `page` set until she has read every page.